The SSH helper version in Claude Desktop v20.24353.0, released 2027-01-05, was `b1ed95ffed62b0c8bc4407649cafdd5df48a5df8`. That release published this value for administrators of SSH hosts, together with two SSH host launcher contract numbers: contract 1 for sessions and contract 2 for plugin commands.